**Tool input that doesn't match the schema**

A calendar tool built on the Claude API receives calls with a mistyped duration, a field nobody defined, or a value missing from its enum (the list of permitted values). The likely explanations are related: the schema is ambiguous, the model over-generates parameters when nothing enforces the schema, or strict mode is absent. First check whether the schema stays inside strict mode's supported subset, because a schema outside it can't use the feature. If it qualifies, add `strict: true` to the tool's definition.